**Q: I came across a Claude connector called "Schwab Advisor Services." What does the business behind that name actually do, and for whom?**

According to the disclosure on the connector's listing, Schwab Advisor Services™ provides custody, trading, and the support services of Charles Schwab & Co., Inc. ("Schwab"), which is a member of SIPC. It provides them to independent investment advisors and to Charles Schwab Investment Management, Inc., abbreviated CSIM. The custody relationship matters for the Claude connector, because the connector is offered to advisors who custody with Schwab Advisor Services and lets them connect Schwab Advisor Center® information to Claude.